The operations director of a freight brokerage, Anika, owns the company's Claude organization, where the browser extension is currently switched off. Dispatchers keep asking her to let Claude click through carrier websites for them, and she wants one switch that covers everyone.

On Team and Enterprise plans, that switch is the **Enable for your team** toggle under Organization settings > Claude in Chrome. It enables or disables Claude in Chrome, the extension through which Claude reads, clicks and navigates websites, for the entire organization. An Owner or Primary Owner account is needed to manage it.

Before turning it on, Anika should review the Help Center article "Use Claude in Chrome safely" (support.claude.com/en/articles/12902428). It covers the risks of browser-based AI, including the prompt injection classifiers, the safeguards in place and the risks that remain.